**Our runbook says Claude's Messages API on Amazon Bedrock is `us-east-1` only and needs an account executive. Where did that come from?**

It describes the launch on April 7, 2026, when the Messages API reached Amazon Bedrock in research preview. The new Claude in Amazon Bedrock (`bedrock-mantle`) endpoint sat at `/anthropic/v1/messages`, accepted the same request shape as the first-party Claude API, and ran on AWS-managed infrastructure with zero operator access. At that point it was available in `us-east-1`, and you requested access by contacting your Anthropic account executive.

The runbook went stale quickly. On April 16, 2026, Claude in Amazon Bedrock opened to all Bedrock customers, with Claude Opus 4.7 and Claude Haiku 4.5 available self-serve in 27 AWS regions.